# Clearing, compaction or memory: choosing for a Claude API agent

Start from what is filling the context window or what is getting lost.

**Old tool output dominates, and the tools are cheap to call again.** Use tool-result clearing, the `clear_tool_uses_20250919` edit under the beta `context-management-2025-06-27`. It swaps older results for placeholders and bounds the window without any inference cost, so the run avoids the hard context limit as well as context rot, the decline in recall that comes with a large context. Local file reads suit it well, because reading a file again is nearly free.

**Old tool output dominates, but the tools are slow or rate-limited.** Clearing still works, with a cost attached. Results can be cleared before the agent is done with them, so total tool calls may rise above those of a run with no clearing, and each repeat call to such an API is expensive.

**The agent's reasoning and user messages dominate.** Clearing does nothing for content that isn't a tool result. Compaction, which condenses the conversation into a summary, handles dialogue and tool results together.

**Both kinds of content grow.** Combine clearing and compaction, and set them so that they divide the work. The Claude Cookbook's context engineering example (published March 20, 2026) ran clearing alone with a 30K trigger and `keep=4`, then used a higher trigger and `keep=6` in its run combining clearing, compaction and memory.

**Knowledge must outlast the session.** Clearing offers no persistence. The memory tool does: Claude keeps files in a memory directory, creating, reading, updating and deleting them, and those files remain for later conversations, so the information doesn't need to stay in the window.